**Tokenless retries in fallback credit: server tool cost**

A tokenless retry, in Claude's fallback credit beta (`fallback-credit-2026-07-01`), is a resend of a refused request without the token that the refusal supplied. If server tools ran during the refused request, this retry runs them again and bills them again. That matters when the token has to be discarded, which happens when server tools ran and the request also set an output format or forced a tool. In that case the application should show the cost or the error to its caller.